**Pay-as-you-go on global, multi-region and regional endpoints**

Pay-as-you-go works with all three endpoint types that Claude Models on Google Cloud (Google managed) offers: global, multi-region and regional. Provisioned throughput has no such blanket answer. Which endpoint types offer it has to be looked up for the specific model. To do that, go to Google Cloud's "Anthropic's Claude on Google Cloud models" documentation (docs.cloud.google.com/gemini/platform/models/partner-models/claude) and open the page for the model in question.